**What should a Python test for Claude prompt caching assert? Asking as someone who's never tested this.**

Send the same request twice and assert that the second response read tokens from the cache. The first call writes the cached prefix, and the second should report a hit in `cache_read_input_tokens`, the `usage` field counting tokens served from cache. Here `send_request` stands for your own function, which assembles the prompt and calls the Claude API:

```python
def test_prompt_cache_hit():
    send_request()
    response = send_request()
    assert response.usage.cache_read_input_tokens > 0
```

Monitoring the `usage` fields serves the same purpose. Either one beats a single look at setup, because caching tends to break later, when prompt-assembly code changes, and the API reports no error when it does.